**Before and after: the problem Circleback targeted and what it built on Claude**

Circleback is a meeting intelligence company whose product runs on Claude. Setting the situation its founders described against what Anthropic's case study says the platform now does shows how the two line up.

| The situation before | What Circleback offers |
|---|---|
| Co-founder Kevin Jacyna, working as a software engineer, would phone someone for context and lose critical details once the call ended. | Jacyna says customers get peace of mind because details from calls can be easily found and referenced, plus time back for high-leverage tasks. |
| Critical information kept vanishing into Slack threads across the organization. | Agentic search helps teams find specific information across their entire meeting history. |
| Teams produced disconnected meeting documents in isolation, making it nearly impossible to link related work or build on earlier discussions. | Companies were deploying Circleback organization-wide in place of specialized tools that create silos, gaining a shared source of truth that improves cross-department collaboration. |

The left column reflects what Jacyna and his co-founder Ali Haghani saw before founding the company, when they noticed critical information was not being captured as well as it could be. The arrival of AI models gave them an opening to convert scattered conversations into structured, actionable organizational knowledge.

On the right side, the company's meeting processing pipelines do the basic work of turning conversations into clear, actionable outcomes. Customers reported that this saved them hours daily, which they put toward higher-impact work.